# Extended thinking and effort in Claude Code subagents

A subagent in Claude Code is a specialized assistant that does a side task in its own context window. Extended thinking and effort level reach it in different ways.

Extended thinking is inherited. A subagent uses the main conversation's extended thinking configuration, and no per-subagent thinking setting exists.

Effort level can be chosen for each subagent. Setting the `effort` field in a subagent's definition makes it run at its own level. When you ask Claude to run a non-fork subagent at a specific level, Claude can also pass an `effort` parameter for that invocation, which requires Claude Code v2.1.292 or later. The parameter overrides the field, and it stays in effect when the subagent is resumed. The `CLAUDE_CODE_EFFORT_LEVEL` environment variable takes precedence over both.

A subagent with neither a field nor a parameter runs at the first of these that applies:

1. The level in `CLAUDE_CODE_EFFORT_LEVEL`, if it is set.
2. The `effort` set for the subagent that spawned it, or a level set only for the current turn, such as a skill's `effort`.
3. The level in `CLAUDE_CODE_SUBAGENT_EFFORT`, if it is set.

This order does not cover forks, forked skills or teammates in agent teams.

If none of the three applies, the outcome depends on the model. A subagent running on the main conversation's model uses the level picked in the session, such as with `/effort`, or set with `--effort`. A subagent on a different model does not get that level, so its `effort` field is the place to choose one.